# Worked example: reading a memory store response from Amazon Bedrock

A developer retrieves a Managed Agents memory store through the beta API on Amazon Bedrock and receives a 200 response. The body is a `BetaManagedAgentsBedrockMemoryStore` object, the type that stands for a `memory_store` on Bedrock. Anthropic's sample response reads as follows:

```json
{
  "id": "memstore_01Wf3kQ8tZxB2mVr7HcJ4aNd",
  "archived_at": null,
  "backend": {
    "type": "managed"
  },
  "created_at": "2026-03-15T10:00:00Z",
  "created_by": {
    "arn": "arn:aws:iam::111122223333:role/ExampleRole",
    "role_id": "AROAEXAMPLEID",
    "type": "role_actor"
  },
  "description": "Per-user preferences and project context.",
  "metadata": {},
  "name": "User Preferences",
  "resource_arn": null,
  "type": "memory_store",
  "updated_at": "2026-03-15T10:00:00Z"
}
```

Eleven top-level fields appear in this sample: `id`, `archived_at`, `backend`, `created_at`, `created_by`, `description`, `metadata`, `name`, `resource_arn`, `type` and `updated_at`.

The key `type` occurs three times at different depths, and each occurrence has its own value. At the top level it is `"memory_store"`. Inside `backend` it is `"managed"`, and inside `created_by` it is `"role_actor"`. Code that reads the response has to follow the right path, for example `backend.type`, to get the intended one.

The `created_by` object in this sample points to an AWS IAM role. Besides its `type`, it carries an `arn`, here `arn:aws:iam::111122223333:role/ExampleRole`, and a `role_id`, here `AROAEXAMPLEID`.

Three fields in the sample hold no content, in two different ways. Both `archived_at` and `resource_arn` are `null`, while `metadata` is an empty object, `{}`. The timestamps `created_at` and `updated_at` share the value `2026-03-15T10:00:00Z`.